# Design note: `@claude` mentions as pipeline triggers in GitLab

**Goal.** Let developers start Claude Code for GitLab CI/CD (beta) by writing a comment that mentions `@claude` in an issue, a merge request (MR) or a review thread.

**Model.** The integration is driven by events. GitLab listens for whichever triggers we select. The resulting job gathers context from the repository and the thread, turns that input into prompts, and runs Claude Code.

**Wiring.** Mention-driven triggering is optional and has two parts:

1. A project webhook for "Comments (notes)" delivers comments to an event listener.
2. The listener checks whether a comment contains `@claude` and, if it does, calls the pipeline trigger API with variables like `AI_FLOW_INPUT` and `AI_FLOW_CONTEXT`.

**Payload.** The `AI_FLOW_*` family, made up of `AI_FLOW_INPUT`, `AI_FLOW_CONTEXT` and `AI_FLOW_EVENT`, is what a job uses when a web or API trigger invokes it with a context payload. Our listener's call to the trigger API is such an invocation, so these variables are the contract between the listener and the job.

**GitLab credentials.** For GitLab API operations, the job uses `CI_JOB_TOKEN` by default. The other option is to create a Project Access Token with `api` scope and keep it in a masked variable named `GITLAB_ACCESS_TOKEN`. We start with the default.

**Security.** The integration is secure by default in this sense: it executes in our own GitLab runners, with our branch protection and our approvals. A mention starts the work, and those same project controls apply to what Claude produces.